# Timeline: one session passing through a self-hosted sandbox

Follow a single task through Claude Managed Agents (beta) when the sandbox is yours. The agent in this example is configured with `claude-sonnet-5-6`, and the task is to write a file.

**Before the session.** The developer already has an agent and a `self_hosted` environment. The model choice was made on the agent; the environment has no part in it. Any Claude model available in Managed Agents could stand in here, for instance `claude-fable-5-2`, `claude-mythos-5-2`, `claude-opus-5-6`, `claude-haiku-5-5` or `claude-haiku-4-5-20251001`.

**Moment 1: the session is queued.** The developer creates the session with the Python SDK, where `client` is an `anthropic.Anthropic()` instance:

```python
session = client.beta.sessions.create(
    agent=agent_id,
    environment_id=environment_id,
)
```

Anthropic places the session on the environment's work queue as a work item.

**Moment 2: a worker claims it.** An environment worker, meaning a process that the developer runs on their own infrastructure to serve that queue, takes the item. It then downloads the agent's skills and the session's memory stores. These downloads are copies for the session, and Anthropic continues to store the skills and memory stores themselves.

**Moment 3: the model asks for a tool.** The model runs on Anthropic's side, not on the worker host. It requests a tool call, and the worker executes that call locally, so the file lands on the developer's own disk.

**Moment 4: the result goes back.** The worker posts the tool result to Managed Agents so that the model can determine its next step. Tool inputs and outputs therefore cross the boundary between the developer's infrastructure and Anthropic's, even though execution stays local.

Moments 3 and 4 repeat for each further tool call in the session.